"Set us up." is the phrase Anthropic tells users to give Claude when they begin with its plugin for manufacturing quotes, quality reports, and supplier requests. Installation comes first, on a Team or Enterprise plan, and the instruction to Claude follows it. The plugin to install before saying the phrase is Claude for Manufacturing.